**Members say our plugin's skills don't work, though the version is stored. Which field tells me whether registration finished?**

None does. The Plugins API doesn't show whether a stored upload finished registering its skills with claude.ai, and registration can be left incomplete by failures other than `registration_pending` too.

Rule out the version's content scan and the plugin's installation settings first. Then act on the pin, which makes the served version change only when someone chooses it.

For an unpinned plugin, upload the same files again to rerun registration. This stores another identical version, normally served at once.

For a pinned plugin, upload the files as a new version and then set `served_version_id` to it. While the plugin is pinned, an upload alone registers nothing, and neither does setting the version already served.